**If you offer zero data retention: user profile setup on Google Cloud, offering by offering**

Zero data retention (ZDR) for end customers changes the setup of user profiles, which attribute Claude requests to those customers. Plan how to separate traffic with your Anthropic account team before linking anything. After that, the work depends on which Google Cloud offering you use.

**Claude Models on Google Cloud (Anthropic managed).** Your organization on this platform holds the profiles. Create them with Google Cloud credentials, since this platform doesn't use an API key for the job, through the latest SDK client for the platform or the organization-level base URL. Requests get the ID from the SDK's user profile argument. For end-customer ZDR, open the Verification Portal and accept the **Platform Zero Data Retention terms**. Claude Platform on AWS asks for the same acceptance in the same portal.

**Claude Models on Google Cloud (Google managed).** The profiles are created in an organization on the Claude API, or in one on Claude Platform on AWS. Each Google Cloud project that sends user profile IDs has to be linked to that organization. The order is:

1. Identify the projects that serve end customers who aren't eligible for ZDR.
2. Before linking those projects, review how to keep ZDR off a Google Cloud project.
3. Link each sending project to the organization that creates your profiles.
4. Tell your Anthropic account team which projects you linked.

Step 2 comes before step 3 for a practical reason: you can't unlink a project yourself.